**Q: Still using `onService:error:detail:` in our Zoom Contact Center iOS code. Is there a newer form?**

There is. In the Zoom Contact Center iOS SDK, `onService:error:detail:` is deprecated, and its replacement adds a `description:` part at the end:

```
onService:error:detail:               (deprecated)
onService:error:detail:description:   (replacement)
```

The Contact Center runbook in the partner-built Zoom plugin, part of Anthropic's knowledge-work-plugins repository, flags this as a deprecation to watch under its version and drift checks. Those same checks advise re-reading the docs and changelog before a release, since names and signatures in the SDK can drift.